Maya runs a small team that builds a live note-taking service for online classes. When a teacher clicks "stop notes," she wants her backend to tell Zoom it is finished, cleanly. The RTMS connection reference in the Zoom plugin, a partner-built plugin in Anthropic's knowledge-work-plugins repository, covers this case. RTMS uses two kinds of WebSocket: a signaling socket for control messages and media sockets for data. The close request, `STREAM_CLOSE_REQ`, goes on the signaling socket, not a media socket:

```javascript
signalingWs.send(JSON.stringify({
  msg_type: 21, // STREAM_CLOSE_REQ
  rtms_stream_id: streamId
}));
```

The same reference warns that the March 2026 changelog did not publish numeric values for the new message types. Maya should confirm the number against the protocol definitions before hard-coding 21.